**Worked example: a monthly organization review with the `ant` CLI and the Claude Admin API**

An administrator reviews an Anthropic organization each month using the Admin API, the API that manages the organization itself. The `ant` CLI reads an Admin API key from `ANTHROPIC_API_KEY` and groups these commands under `ant beta:organization`.

```bash
ant beta:organization:users list
ant beta:organization:invites list
ant beta:organization:rate-limits list
ant beta:organization:analytics:usage list
ant beta:organization:analytics:cost list
```

The first command reads members from `/v1/organizations/users`. Changes go through `update` or `remove` on the same resource. The second reads `/v1/organizations/invites`, where `create` issues an invite and `delete` discards an unwanted one. On both lists, `--limit` caps the number of results, unlike most `ant` list commands, where it sets the page size.

Line three calls `GET /v1/organizations/rate_limits` for organization-wide limits. The last two query usage and cost analytics, a beta feature, at `/v1/organizations/analytics/usage` and `/v1/organizations/analytics/cost`.

To turn the review into a Python job on an SDK release from August 26, 2026 or later, each command maps to an accessor under `client.beta.organization`:

| Task | Accessor | Methods |
| --- | --- | --- |
| Members | `.users` | `list`, `update`, `remove` |
| Invites | `.invites` | `create`, `list`, `delete` |
| Organization rate limits | `.rate_limits` | `list(model=..., group_type=...)` |
| Usage (beta) | `.analytics.usage` | `list` |
| Cost (beta) | `.analytics.cost` | `list` |

One later addition cannot come from a CLI command. Customer-managed encryption key (CMEK) external keys at `/v1/organizations/external_keys` have no listed `ant` command, so that step would use `create` or `validate` on `client.beta.organization.external_keys`.